An error or interruption during a Claude Managed Agents turn can leave a live preview (event deltas, beta) without its buffered `agent.message`, which may never show up. A client that waits only for that message would keep the preview open. Another event is delivered even in those cases, and after it the preview receives no more text fragments. The client should close every unreconciled preview on that event, `span.model_request_end`.